Benchling said on Anthropic's Claude for Life Science Teams page that AI in R&D only works through an ecosystem. In its view Anthropic is doing this right, by bringing together the best technologies while putting access, governance and interoperability first. Benchling described its own position by saying that scientists have trusted it for more than a decade as the source of truth for experimental data and to modernize their workflows.